**Agent Skills request checklist (Messages API, Python)**

Agent Skills need three elements on every request. The call is `client.messages.create(...)`, with no beta header. The `container` argument holds a `skills` list that selects the skills available inside the execution container. The `tools` argument includes `code_execution_20260521`, since skills execute via code execution in that container.

```python
client.messages.create(
    model="claude-opus-5-6", max_tokens=16000,
    container={"skills": [{"type": "anthropic", "skill_id": "xlsx", "version": "latest"}]},
    tools=[{"type": "code_execution_20260521", "name": "code_execution"}],
    messages=[{"role": "user", "content": "Build a monthly sales spreadsheet"}],
)
```